**Re-weighting the latency notebook's blended figures**

Readers of the Claude Cookbooks latency notebook should re-weight its per-job results to match their own traffic, since the blended figures count letters, quotes and pre-screens a third each and weight the levels inside each job equally. Those levels measure the work involved. A payment or full denial letter is A1, and a partial denial or total loss letter is A2. The number of manual rules that apply places a quote between B0 and B8. A repair shop's count of flagged prior claims in the ledger places a pre-screen between C0 and C4. Each task in the `desk_agent` eval carries this grade as `level`.